**Q: We've beaten budget every single month this year. What might a pattern like that be telling us?**

Consistently favorable variances may mean the budget was too conservative, a practice known as sandbagging. That reading comes from the variance-analysis skill in Anthropic's finance plugin, which tracks how variances evolve over the year to identify systematic bias.

It interprets four other patterns. Consistently unfavorable variances may reflect a too-aggressive budget or execution issues. Growing unfavorable variances point to deteriorating performance or unrealistic targets. A shrinking variance is the normal pattern, with forecast accuracy improving through the year. Volatile variances point to an unpredictable business or poor forecasting methodology.